**The curriculum of the Claude Code webinars**

Anthropic lists five skills that its webinar series on Claude Code teaches. The first two both involve CLAUDE.md. In the first, CLAUDE.md is combined with smart prompting and structured workflows to build a persistent, project-aware setup. In the second, it is paired with Hooks to control Claude's behavior.

The third skill is parallelizing Claude, which Anthropic ties to major productivity gains. The fourth extends Claude Code over the length of the software development lifecycle, abbreviated SDLC. Anthropic marks the span by its two ends: feature research at one, and CI/CD, meaning continuous integration and delivery, at the other.

The fifth skill concerns new capabilities. Attendees learn to use the latest features Anthropic has shipped, and to use them the way the Claude Code team itself does.

That last item matches how Anthropic describes the sessions as a whole, where the Claude Code team's own practice is the reference point. The workflows attendees walk through are ones the team actually uses. News of releases comes from the people who shipped them. Questions from attendees receive direct answers.

A developer taking the series would therefore meet CLAUDE.md twice, once as part of project setup and once alongside Hooks for behavior control, and would also cover parallelization, SDLC-wide use and the newest features.